A nightly job written by Sofia, a contractor for a property management firm, relabels connected buckets and logs only "failed: 400" or "failed: 403". Those lines give her little to search for in the morning.

The response body has more detail. Her job calls the Claude API's beta Update External Storage endpoint, which renames External Storage, a bucket in the organization's own cloud account. The endpoint has two specific error codes:

- `invalid_storage_arn`, with HTTP status 400
- `sandbox_egress_restricted`, with HTTP status 403

Each code is the value of `error.details.error_code` in the response body, so Sofia should parse the JSON and log that nested field along with the status. The endpoint can also return the Claude API's general HTTP errors, like any method. Her handler therefore needs a fallback branch for failures that match neither code.